"Can we just deploy the sample?" asks the manager of a coworking space, whose contractor is building a Python agent to post room availability on listing websites. The contractor found a small working driver, the code that controls the browser for Claude, and it ran on the first try.

The sample lives in the `browser-toolset` directory of the `anthropics/claude-quickstarts` repository on GitHub:

```
https://github.com/anthropics/claude-quickstarts/tree/main/browser-toolset
```

It is a minimal driver in Python and TypeScript for the SDK's browser toolset, the beta class that works with the browser use tool (`browser_toolset_20260801`). It controls Chromium through the Chrome DevTools Protocol.

The answer to the manager is no, because the example isn't production code. The contractor should read it to learn how a driver is put together. For the live service, she can write her own driver or start from a partner's.